The rollout plan for a cruise line's excursion recommender has a line that reads "enable our own encryption keys for Claude," with no owner beside it. The project's engineer needs to know who can complete that task.

The feature is customer-managed encryption keys (CMEK), and turning it on for an organization is done by that organization's Anthropic account team. The plan's line therefore becomes a request to the account team.

Before sending it, the engineer can check the Claude Console by opening the Data retention page and selecting **Organization** from the dropdown menu at the top. A missing **Encryption keys** section at that point means either that CMEK is off for the organization or that the engineer's role doesn't include the section.